**Q: My dashboard marks a Claude Managed Agents turn as complete as soon as the session status reads `idle`. A colleague says that's unreliable. Who's right?**

Your colleague is. A status of `idle` alone doesn't mean the turn is over. A session also goes idle when it needs something from your client, for example a decision on a tool call that requires confirmation. Look at the most recent `session.status_idle` event and read its `stop_reason`. If `stop_reason.type` is `requires_action`, the turn isn't finished, so keep consuming the stream and respond. If it's any other value, your stream loop can stop.